**Revoke API Key with curl**

The Claude API's beta Revoke API Key endpoint can be called from a shell with curl. The request uses `-X POST`, sends an empty body marked by `Content-Length: 0`, sets the optional `anthropic-version` header, and authenticates with a bearer token taken from `$ANTHROPIC_API_KEY`. The variable `$API_KEY_ID` names the key that is turned off, and that can't be undone.

```bash
curl https://api.anthropic.com/v1/organizations/api_keys/$API_KEY_ID/revoke \
    -X POST \
    -H 'Content-Length: 0' \
    -H 'anthropic-version: 2026-10-21' \
    -H "Authorization: Bearer $ANTHROPIC_API_KEY"
```